An engineer at an events agency proposes saving the value Zoom sends back after a user approves the app and letting a nightly job process it later. The partner-built Zoom plugin's token-lifecycle guide rules this out. That value is the OAuth authorization code, a temporary code the app trades for an access token and a refresh token. It is one-time use, becoming invalid after the exchange, and it lives for only 5 minutes. The guide's instructions are to exchange the code immediately on receiving it, not to cache or store authorization codes, and not to delay the exchange. In the guide's example, the `/callback` route reads `code` from `req.query` and posts it to `https://zoom.us/oauth/token` in the same request. The resulting tokens are what get saved.